**`tools` and `model` in an Agent Skills request**

`tools` and `model` both carry a requirement when a Claude Messages API request uses Agent Skills. The `tools` list has to enable the code execution tool, since Skills depend on code execution. The `model` value has to name a model that supports that tool. In the Python SDK, these two arguments meet both conditions:

```python
model="claude-opus-5-6",
tools=[{"type": "code_execution_20260521", "name": "code_execution"}],
```

They accompany the `container` parameter, whose `skills` array lists the Skills that Claude can use.